Data analysts at Omar's company write scripts in Claude Desktop's Code tab rather than a terminal. Omar wants the rule that blocks reading `.env` files to follow them there as well.

The fit is a Claude apps gateway managed policy in `gateway.yaml` that uses the `code` key, which holds Claude Code settings and can cover the Code tab. The key alone is not enough. The policy also needs a `desktop` key, which may be empty, and users' machines need setup before the settings apply there.

```yaml
managed:
  policies:
    - match: {}
      code:
        permissions: { deny: ["Read(./.env)"] }
      desktop: {}
```

There is a side effect that Omar tells the analysts about in advance: web search turns off in Claude Desktop. He also checks that every gateway replica runs Claude Code v2.1.296 or later, since an earlier gateway refuses to start on `code`, and that no `cli` or `settings` block remains in the file.